**Unlink timing in Linked billing**

An unlink in Linked billing, part of Claude Platform OAuth (beta), takes effect after a short delay. New requests that bill the customer typically stop within about 10 seconds. That timing holds whoever performed the unlink, whether your organization or the customer's. Requests that are already running at that moment finish, and they are billed to the customer.